`enforcement_status[]`, the query parameter that filters `GET /v1/user_profiles` by enforcement status, depends on the beta header version. Under the `user-profiles-2026-09-04` beta header, and under any earlier one, the Claude API rejects the filter with `invalid_request_error`. List User Profiles is a beta endpoint, and beta headers are passed in its optional `anthropic-beta` header.